**The ownership question during an import**

When a user brings an export file into Claude Desktop on third-party (3P), the app asks whether the file is the user's own, because it has no way to check who created it. Without that confirmation, the import is limited to sessions plus the projects and attached files they use. Import is available when an administrator turns on `enabled` under `claudeAiImport`. Besides export files from other devices, that key lets users bring in a claude.ai data export and earlier sessions already on the device.